The moment her first trial call returned an answer, the developer of a car-wash subscription bot started a ten-minute timer on her phone. She means to switch customers to the new workspace when it rings.

The duration is right, but the timer began on the wrong event. With Enterprise Frontier Safeguards (EFS), in beta on Claude Models on Google Cloud (Anthropic managed), the 10 minutes run from when the first new object arrives under `safeguards-data/slab/` in her organization's folder of the bucket. She should look there and restart the timer from that arrival.

During the wait, the EFS workspace receives only test requests with no sensitive data, and customer traffic stays on her existing workspaces. If another workspace already sends data to that bucket, new objects don't confirm her change, so she asks her Anthropic account team before moving real traffic.